`escape_clock_unknown` is a required boolean in the claude-for-manufacturing plugin's quality register record, true when parts reached a customer and no notification window could be computed. The escape clock itself, `escape_clock`, is the notification deadline taken from the NCR (nonconformance report). On the Quality Register page, a row with `escape_clock_unknown` true is sorted with the escape clocks, at the top, and reads *window unknown*.